A QA engineer is building an automated test that makes a throwaway Zoom document at the start of each run and removes it at the end. Two File Management operations in the Zoom Docs API cover this, as listed in the Zoom plugin's reference in Anthropic's knowledge-work-plugins repository.

```
POST   https://api.zoom.us/v2/docs/files
DELETE https://api.zoom.us/v2/docs/files/{fileId}
```

POST `/docs/files` creates a new file, and its operation ID is `CreateDoc`. DELETE `/docs/files/{fileId}` deletes a file, and its operation ID is `DeleteFile`. The create call has no identifier in its path, while the delete call names one file through `{fileId}`. Scope names are defined per operation, so he looks up both operations on the Zoom API Hub for their exact scopes before implementing the test.